Players in the middle of a board game ask a rules referee app, built on the Claude API with thinking on, to settle disputes. Hoping for snappier rulings, the developer cut the response ceiling sharply. Tricky questions now sometimes return with no ruling at all.

The ceiling is `max_tokens`, a stop the API enforces on one response and the model cannot see. With thinking on, it covers thinking and tool calls as well as text. A hard question can spend the whole cap on reasoning and rulebook lookups, ending the request before any answer is written.

`max_tokens` is a backstop rather than a tuning knob, and that holds even where general latency advice suggests it as an output limit. The developer should set it above what healthy rulings need, first counting how many recorded requests a given value would have ended.